**Anatomy of a container image for a Python Claude Agent SDK agent**

The Claude Cookbook recipe "Hosting your agent", published May 22, 2026, packages a Python research agent into one Docker image that serves every hosting tier. The image needs two runtimes. Python comes from the base image, `python:3.11-slim`. Node.js 20 is added from NodeSource, and npm then installs the Claude Code CLI, pinned to version 2.1.140. The CLI belongs in the image because the Claude Agent SDK drives it under the hood.

The nine build steps run in this order:

```dockerfile
FROM docker.io/library/python:3.11-slim
RUN apt-get update \
 && apt-get install -y --no-install-recommends curl ca-certificates \
 && curl -fsSL https://deb.nodesource.com/setup_20.x | bash - \
 && apt-get install -y --no-install-recommends nodejs \
 && npm install -g @anthropic-ai/claude-code@2.1.140 \
 && apt-get purge -y curl \
 && apt-get autoremove -y \
 && rm -rf /var/lib/apt/lists/*
WORKDIR /app
COPY hosting/requirements.txt ./hosting/requirements.txt
RUN pip install --no-cache-dir -r hosting/requirements.txt
COPY research_agent/ ./research_agent/
COPY utils/ ./utils/
COPY hosting/server.py hosting/run_once.py hosting/entrypoint.sh ./hosting/
RUN chmod +x hosting/entrypoint.sh && touch hosting/__init__.py
```

Three hosting files arrive in the last `COPY`, each with its own role. `entrypoint.sh` is marked executable and checks its arguments. If `serve` is not among them, `run_once.py` takes over: it hands the value of `$PROMPT` to `research_agent.agent.send_query()` and exits with status 0. The third file, `server.py`, is a FastAPI app of about 100 lines for conversations that continue over several requests. It accepts follow-up messages and resumes the correct session, meaning the prompt history, tool calls and results that the SDK has written to disk. It contains no authentication, which has to come from a gateway placed in front of the container.